Halfway through a quote, a customer of a moving company leaves to measure a sofa. Their next message gets a 404 with `thread_not_found`. The quote assistant uses Claude API message threads (beta), which keep a conversation on the server for a short time, and it recovers by replaying its own copy.

First remove `cache_control` breakpoints from earlier messages. If you place message breakpoints yourself, keep one on the last block, so the request stays within the limit of 4. Drop any response that stopped with `schema_enforcement_failed`. Then send everything, including the new message, with `system` and any `tools`. In this Python example for Claude Opus 5.6, `history` is the cleaned copy:

```python
replay = client.beta.messages.create(
    model="claude-opus-5-6",
    max_tokens=1024,
    system="You prepare moving quotes.",
    messages=history,
    thread={"type": "create"},
    betas=["message-threads-2026-08-12"],
)
```

The next turn continues with `replay.id` as its `previous_message_id`.